Say each weather lookup should be followed by a short user note. With the Claude Python SDK's beta tool runner, act only on `tool_use` turns, compute the result, and confirm it isn't `None`. Then add three things together: Claude's message, the tool result and your note. All three are needed because the runner stops appending for that iteration once you call `runner.append_messages()`. Here `get_weather` is a tool defined with `@beta_tool`.

```python
client = anthropic.Anthropic()
runner = client.beta.messages.tool_runner(
    model="claude-opus-5-6",
    max_tokens=1024,
    max_iterations=10,
    tools=[get_weather],
    messages=[{"role": "user", "content": "What's the weather in Paris?"}],
)

for message in runner:
    if message.stop_reason != "tool_use":
        continue
    tool_response = runner.generate_tool_call_response()
    if tool_response is not None:
        runner.append_messages(
            message,
            tool_response,
            {"role": "user", "content": "Use Celsius."},
        )
```